A company on the claude.ai Team plan can't automate member management for that organization programmatically through Anthropic's administrative interface for members, workspaces, invites, and API keys. That interface, the Admin API, serves only Claude Console and Claude Enterprise organizations. If the company has a Claude Console organization, the API works with that one. Someone with just an individual Console account needs to visit `platform.claude.com/settings/organization` (the Organization settings page) and set up an organization before an Admin API key can be created.